An owner on HubSpot Starter or Free who runs a campaign through Anthropic's small-business plugin receives a CSV export in place of social posts staged in HubSpot. The stated reason is that social staging needs Marketing Hub Professional, so on the lower tiers Stage 5 (HubSpot staging) is skipped. Both the tier requirement and the CSV fallback are set by the canva-creator skill, which links its file `reference/hubspot-staging.md` on this point.